Extended thinking and adaptive thinking differ in how a Claude API request controls depth. Extended thinking, a deprecated setting for earlier Claude models, takes a fixed amount in `budget_tokens`, as in `thinking={"type": "enabled", "budget_tokens": 10000}`. Adaptive thinking has no budget field and reads its depth from `output_config.effort`, as in `thinking={"type": "adaptive"}` with `output_config={"effort": "high"}`. When migrating, a budget should not be translated into an effort level; the level is chosen from the model's recommended level and the developer's own evaluations.